Spreadsheet exports from a bakery chain's tills are the only input to its nightly reformatting agent. The developer wants to keep the built-in tools but remove searching and page fetching, without giving up the whole bundle.

Claude Managed Agents allows this per tool. The built-in toolset, `agent_toolset_20260401`, has a `configs` list in which each entry names one tool and sets `enabled`. With the Python SDK:

```python
agent = client.beta.agents.create(
    name="Coding Assistant",
    model="claude-opus-5-6",
    tools=[{
        "type": "agent_toolset_20260401",
        "default_config": {"enabled": True, "permission_policy": {"type": "auto"}},
        "configs": [
            {"name": "web_fetch", "enabled": False},
            {"name": "web_search", "enabled": False},
        ],
    }],
)
```

Those two entries disable both web tools. Changing a value to `True` switches that tool on, which is appropriate only when the job as described needs the web; general-purpose or open-ended jobs leave both off.